**Q: Claude Tag API, bundle and plugin errors. Exact strings?**

The beta Claude Tag API's bundle-related error codes include `bundle_attachment_not_supported`, `bundle_limit_exceeded` and `bundle_on_call`, and its plugin-related codes include `plugin_limit_exceeded`. Each string is the value of the `error_code` field in a dedicated error-details object. In the same order, those objects are `BetaBundleAttachmentNotSupportedErrorDetails`, `BetaBundleLimitExceededErrorDetails`, `BetaBundleOnCallErrorDetails` and `BetaPluginLimitExceededErrorDetails`. The bundle limit object, for example, looks like this:

```json
{
  "error_code": "bundle_limit_exceeded"
}
```

Bundles and plugins have separate limit codes, so `bundle_limit_exceeded` and `plugin_limit_exceeded` are two distinct values.